A one-hour prompt cache can expire while a long conversation sits untouched, and the next message would then reprocess all of it. Claude Code 2.1.299 heads this off in the terminal by compacting first. Two conditions trigger the step: the conversation holds 200K+ tokens, and it has been left idle for roughly 54 minutes, shortly before the cache's hour runs out. The Claude Code changelog calls this behavior idle compaction.